Beta is the status of Claude Managed Agents outcomes on every model. An outcome describes the end result a session should reach and how its quality is measured, and the agent iterates toward it. The status is a property of the feature and does not vary with the model: a session on `claude-opus-5-6`, one on `claude-sonnet-4-6` and one on `claude-haiku-4-5-20251001` all use outcomes in beta.